**Must URL rules be coded into the driver?**

*I assumed any limits on what the agent does have to be hand-written inside my driver, since that's what touches the browser. Right?*

Not necessarily. The browser and computer toolsets, in beta in Anthropic's Python and TypeScript SDKs, let you configure checks that the SDK runs for you. Two examples are a URL policy for the `navigate` action and an approval callback. The SDK sits between Claude and your driver (the code that operates the browser or desktop), evaluates the checks you set up, and forwards only the calls that pass. A `navigate` call rejected by your URL policy is therefore never handed to the driver. The checks that run are the ones you configure, so setting them up is still your job.